**Why async Claude streams don't block the calling thread in Java**

Subscribing to an asynchronous Claude API stream with the Anthropic Java SDK leaves the current thread unblocked, and no executor setup is needed for that. In the line below, `client` is an `AnthropicClient` and `params` is a `MessageCreateParams`.

```java
client.async().messages().createStreaming(params).subscribe(chunk -> System.out.println(chunk));
```

Since no executor is passed here, the streaming work goes to the client's stream executor. Unless the client was configured otherwise, that is a dedicated, per-client cached thread pool `Executor`.